**Why can't I change a member's role by passing their email?**

*Inviting by email worked, so I expected the same for updates in the Anthropic Admin API.*

The two operations identify people differently. An invite is addressed to an email, while an existing member is identified by a user ID that starts with `user_`. Both calls share the `role` parameter. In Python:

```python
client.beta.organization.invites.create(email="user@example.com", role="developer")
client.beta.organization.users.update("user_...", role="developer")
client.beta.organization.users.remove("user_...")
```

The third line removes a member from the organization, again by ID. To get the ID for an address you know, loop over `client.beta.organization.users.list(limit=10)`, whose items carry `id`, `email` and `role`.